# Code review: session helpers for the TypeScript Agent SDK

The submitted helpers operate on a `Query` object from `query()`:

```typescript
import { query } from "@anthropic-ai/claude-agent-sdk";
type Session = ReturnType<typeof query>;

async function switchModel(q: Session, model: string) {
  await q.setModel(model);
  await q.setMaxThinkingTokens(8000);
}

async function loadLogo(q: Session) {
  return (await q.readFile("assets/logo.png"))!;
}

async function undo(q: Session, messageId: string) {
  await q.rewindFiles(messageId);
}
```

**`switchModel`, first call.** `setModel()` is limited to streaming input mode, as is `setPermissionMode()`, so note that for callers. The call has a side effect: a session in `auto` mode changes to `default` mode if the new model doesn't support auto mode. Also make `model` optional, since `undefined` or `"default"` resets to Claude Code's default model.

**`switchModel`, second call.** `setMaxThinkingTokens()` is deprecated. Use the `thinking` option instead. While the call remains, remember that passing `null` undoes earlier calls and brings back the `thinking` or `maxThinkingTokens` option that the session began with.

**`loadLogo`.** The non-null assertion is unsafe, because `readFile()` resolves `null` on a permission denial, a missing file or a transport error. Otherwise it yields an `SDKControlReadFileResponse`. A PNG is binary and needs base64 encoding. The read cap is 1 MB by default, and `maxBytes` can raise it to a ceiling of 10 MB. The path resolves against `cwd`, and the method needs SDK v0.2.121 or later.

```typescript
async function loadLogo(q: Session) {
  const file = await q.readFile("assets/logo.png", {
    encoding: "base64",
    maxBytes: 5_000_000,
  });
  if (file === null) throw new Error("Could not read logo");
  return file;
}
```

**`undo`.** Confirm that the session sets `enableFileCheckpointing: true`, which `rewindFiles()` requires. The helper restores files to their state at that user message straight away. Show the user a preview first with `rewindFiles(messageId, { dryRun: true })`.